**Q: I'm new to ToolUniverse and would like to look around before adding it to the Claude Desktop App. Where can I try it, and where do I go when I get stuck?**

Start with AIScientist.Tools, ToolUniverse's interactive web platform. It is a live interface for discovering and executing tools, with 700+ scientific tools to explore. The ToolUniverse Documentation covers installation, usage and advanced features, and it includes a quick start tutorial for a 5-minute setup. Video demonstrations are on YouTube. For peer support and collaboration, join the ToolUniverse Slack Community. Bug reports and feature requests go to GitHub Issues.